**What actually triggers a new environment key landing in the `cma-environment` Secret? Is there a CronJob or controller I should be monitoring? Self-hosted Claude Managed Agents via the Helm charts.**

Nothing renews the key in the background. One event does it: running the `cma-server` chart's `helm upgrade` command while the current key expires within 60 days. On such a run, the chart stores a new key in the Secret. If nobody runs that upgrade in the window, the key that the charts created reaches the end of its 365 days.

Monitor the expiry itself, which you can read with:

```bash
kubectl -n cma describe secret cma-environment
```

After the upgrade stores a new key, restart `deployment/cma-dispatcher` in the `cma` namespace so that the dispatcher reads it.